Elena tapped the space bar, spoke half of a refactoring request to Claude Code in her terminal, and got pulled into a hallway conversation. Back at her desk, her words sit in the prompt, Claude hasn't responded, and the footer reads `text kept · enter to send`.

In Claude Code voice dictation, that footer text or `dictation stopped` means the words still in the prompt haven't been sent. Pressing `Enter` sends them. In tap mode she can also resume: with the words unedited, she puts the cursor at their end and taps `Space` to record more.

Elena expected the prompt to go out by itself, which matches earlier versions. Before v2.1.332, tap-mode recordings stopped after 15 seconds with no recognized words or after two minutes, and Claude Code then sent the transcript if it had three or more words.